**Q: Can the Claude Code gateway turn away people who haven't picked up our org's settings? And what shows up in the audit trail?**

Claude Code 2.1.340 brought gateway changes for both. The first is a new option, `managed.require_loaded_settings`. It makes the gateway refuse requests from people whose Claude Code hasn't loaded your organization's settings. The second concerns audit events, which in the same release began to include sign-ins, along with the IP address and the user agent of each request. So from 2.1.340 the gateway can reject clients that lack the organization's settings, and its audit events record where each request came from.